Kenji builds an internal support tool that runs Claude Code on Microsoft Foundry with custom instructions. Most of the text stays the same, a small part changes on each run, and he wants the stable part marked for caching on its own.

He passes the instructions with `--system-prompt` and separates the two parts with this line:

```
__SYSTEM_PROMPT_DYNAMIC_BOUNDARY__
```

Claude Code 2.1.334 changed how such a prompt is handled: the text above the line gets its own cache breakpoint, a marker for prompt caching. The change applies on Bedrock, Agent Platform, Foundry and gateways, or with experimental betas off. Kenji's Foundry setup qualifies, so he puts the stable instructions above the line and the changing text below it.